Deferring an MCP server's toolset cut cost by 20% in an Anthropic measurement on Claude Sonnet 5. A public GitHub MCP server was attached through the MCP connector to a 20-issue triage job, which cost $0.56 a run deferred and $0.70 loaded. Both arms answered 17, 16, and 16 issues correctly over three runs. The requests contained no tool search tool. Deferred runs called none of the server's tools, while each loaded run called `issue_read` 3 or 4 times.